**Claude Code usage figures at Money Forward**

Claude Code had been adopted by more than 80% of Money Forward's engineers, with over 70% using it daily, according to Anthropic's case study on the Japanese financial software company. The code acceptance rate exceeded 90%, which the case study takes to show that engineers trusted the output enough to integrate it without extensive review. An internal survey of early adopters found average savings of 7 hours per week per engineer.